**The page object returned by list calls (Claude API PHP SDK)**

The page object is what every list call in the Claude API PHP SDK returns, `$client->models->list()` included. It can be placed in a `foreach`, which makes a mistake easy to miss: the loop runs, but each value it produces is a page rather than a single item.

```php
foreach ($client->models->list() as $page) {
    // $page is a page, not a model
}
```

Individual items come from two methods on the page: `pagingEachItem()` for all of them, `getItems()` for the current page only.